**Q: Claude made my travel itinerary and the content is good, but the design feels bland. How do I push it further in a follow-up?**

Give Claude specific aesthetic instructions and ask it to push beyond defaults, which is how you get more artistic output. A follow-up prompt in the same conversation could read: "The color scheme feels generic. Choose something unique and aesthetically beautiful—design this like you're a creative director at a top branding agency—every choice should be intentional and elevated. Tighten the formatting to reduce white space and pack in more detail without losing readability." That prompt names what is wrong, sets a design role for Claude, and gives concrete direction on color and spacing.